# True or false: PHI and review under Enterprise Frontier Safeguards

Each statement concerns Enterprise Frontier Safeguards (EFS), a beta feature, on Claude Models on Google Cloud (Anthropic managed). PHI is protected health information, a BAA is a Business Associate Agreement with Anthropic, and ZDR is Zero Data Retention.

**"Accepting the terms is enough to get access."** False. Anthropic also needs a record that the organization doesn't process PHI. Follow the Verification Portal's prompts if it asks about PHI, and otherwise ask your Anthropic account team to add the record.

**"The organization can take up HIPAA readiness after that record exists."** False. The record rules out HIPAA readiness for that organization.

**"A company with a BAA and Legacy ZDR can confirm through its account team instead of the portal."** False. Neither channel should be used to confirm that its current organization is free of PHI. Such a company uses EFS in a new organization.

**"Some organizations see a PHI checkbox more than once."** True. If an organization already has EFS access and has both a Legacy ZDR arrangement and a BAA, the Claude Console presents a required checkbox about PHI each time EFS is turned on for a workspace.

**"Anthropic Human Review can stay on for an EFS workspace."** False. It's always off with EFS, and the Console switches it off when you save or create the workspace with your bucket. After the change takes effect, the small, specialized Anthropic team stops reviewing that workspace's new prompts and responses. Your team reviews Safety Cases.

**"The response window opens when a reviewer first sees a Safety Case."** False. The 7 days count from when Anthropic sends it, which is why you monitor your bucket.